**Q: I've been using Claude for free for a while now and I think I'm ready to pay for Max. A friend told me I'd have to make a fresh account for that. True?**

No, your current account is the one you upgrade. To go from free Claude to the Max plan, which is a paid plan for individual consumers, log in to your Claude account and select "Upgrade to Max." You'll then choose between the two usage tiers, 5x and 20x. After that, enter your payment information and confirm the subscription. Creating an account is only a step for people who are new to Claude.